**Polling a Managed Agents session's events. Do I fetch more with `offset=` or something like `page=2`?**

The parameter is `page`, but its value is a page identifier such as `page_abc123` rather than a number. Event lists that you poll from a Claude Managed Agents session (beta) are paginated, and you request the next page by adding that parameter to the same GET:

```bash
HEADERS=(
  -H "Content-Type: application/json"
  -H "x-api-key: $ANTHROPIC_API_KEY"
  -H "anthropic-version: 2026-10-21"
  -H "anthropic-beta: managed-agents-2026-04-01"
)

curl "https://api.anthropic.com/v1/sessions/$SESSION_ID/events?page=page_abc123" \
  "${HEADERS[@]}"
```

Here `page_abc123` is an example value. The first request is the same URL without any query string. If you would rather receive events over SSE than page through them, open `/v1/sessions/$SESSION_ID/events/stream` with `curl -N`.